`max_tokens` sets the output limit of a Messages API request, and it needs a large value when Claude Opus 5 or Claude Opus 4.8 uses `xhigh` or `max` effort, the two highest levels of token spending. The extra room lets the model think and act across subagents and tool calls. A reasonable default is to begin at 64k tokens and tune the number from there for the workload.